**Worked example: a Fable limit reset for a Claude Code user**

Priya works mostly in Claude Code in her terminal. This week she has spent part of her weekly usage on Fable models and part on other models. Her account has a five-hour limit, which she has just used up, and she has been billed for some extra usage. Her account shows a Fable limit reset, a type of Claude limit reset.

She can't trigger it from the terminal, because Claude Code in the terminal or IDE doesn't currently offer the "Reset for free" button. A browser, Claude Desktop or the mobile apps would all work. She opens Claude on the web, goes to Settings > Usage, clicks "Reset for free" in the Limit resets section, and confirms with a second click on "Reset for free."

| Item | After the Fable limit reset |
|---|---|
| Weekly usage spent on Fable models | Given back |
| Weekly usage spent on other models | Stays where it is |
| Five-hour limit | Fully refilled, including usage on other models |
| Extra usage already billed | Not refunded |
| Usage credit balance | Unchanged |

Back in the terminal, the restored usage applies in Claude Code, since limits are shared across her Claude account. The five-hour row of the table depends on the account: it applies to Priya because hers has a five-hour limit.